**Q: Transit buffer defaults in renewal-tracker? And can I see what it assumed?**

The renewal-tracker skill in Anthropic's claude-for-legal repository (commercial-legal plugin) stores delivery time for a cancellation notice in the register field `transit_buffer_days`. The default values are 0 for electronic notice, 5 for domestic certified mail and 10 for international registered post, or whatever the contract itself specifies. That number is subtracted from `cancel_by_effective`, the last business day on which notice is effective, to give the date the notice must be sent. You can see the assumption: the upcoming-renewals report has a detail column showing `cancel_by_effective`, `notice_method` and `transit_buffer_days`, so a reader can view the gap and challenge the buffer.